With `https://echo.abcd1234.tunnel.anthropic.com/mcp` assembled by hand on his clipboard, the developer of a laundromat machine-status app hunts for a place to paste it into his agent's settings.

For MCP tunnels on Claude Platform (research preview), which let Claude call a private MCP server that listens on no public port, the Claude Console takes the address in parts. While setting up the agent in the **Create session** flow, he finds **MCP servers**, clicks **MCP server**, and selects his tunnel. Two fields remain:

- **Subdomain**: `echo` in the quickstart, matching the `echo` route in `config/mcp-proxy.yaml`
- **Path**: `mcp`

Those values correspond to the sample server's address, `https://echo.<your-tunnel-domain>/mcp`. If the card shows **Connect** or **Needs vault**, he can ignore it, because the quickstart's sample server requires no authentication.